Once Docker was running and her token was saved, release manager Priya still had to tell her Python agent to use GitHub. In the Claude Agent SDK that happens in `ClaudeAgentOptions`, passed to `ClaudeSDKClient`. The Claude Cookbook's observability agent notebook (September 12, 2025) attaches the GitHub MCP (Model Context Protocol) server like this:

```python
github_mcp = {"github": {
    "command": "docker",
    "args": ["run", "-i", "--rm", "-e", "GITHUB_PERSONAL_ACCESS_TOKEN",
             "ghcr.io/github/github-mcp-server"],
    "env": {"GITHUB_PERSONAL_ACCESS_TOKEN": os.environ.get("GITHUB_TOKEN")},
}}

async with ClaudeSDKClient(
    options=ClaudeAgentOptions(
        model="claude-opus-5-5",
        mcp_servers=github_mcp,
        allowed_tools=["mcp__github"],
        disallowed_tools=["Bash", "Agent", "WebSearch", "WebFetch"],
        permission_mode="acceptEdits",
        setting_sources=[],
    )
) as agent:
    await agent.query("Summarize open pull requests in anthropics/claude-agent-sdk-python.")
    async for msg in agent.receive_response():
        print(msg)
```

`mcp_servers` attaches the server. `allowed_tools` governs permission prompting only, so `disallowed_tools` is what keeps the agent on MCP tools. An empty `setting_sources` means no user or project settings, only the servers configured here.